**Q: I'm new to Claude Managed Agents. I've enabled workflows in my agent's config. Is that the whole setup, or is there another step?**

There is one more piece, and it goes in the system prompt. Setting up dynamic workflows, where an agent runs many agents in phases as a background workflow run, involves both a configuration setting and a prompt line.

The setting is the one you have already added:

```
multiagent: {type: "multiagent_20261001", workflows: {type: "enabled"}}
```

The prompt line tells the agent when to start a workflow run. The system prompt is the `system` field of the agent, so the line belongs there. Think about which of your tasks call for a run, such as a job over hundreds of documents or many sources, and state that condition in the line.